When working out why a Slack channel can't be removed through the beta Claude Tag API (Claude Enterprise only), three features of the channel can be ruled out as causes: its plugins, its skills, and its channel managers. None of them stops a removal request. The cause lies elsewhere, for instance in Claude still being on, which returns `400` with `slack_channel_enabled`, or in a restricted runner pool, which returns `400` with no `error_code`.